**`has already been redeemed`: a spent fallback credit token**

`fallback_credit_token: has already been redeemed; retry without it` means that a token from a message thread has been used before. Tokens from message threads work once, and a second attempt gets this 400 `invalid_request_error`. As the message itself says, the request should be sent again with the token removed. These tokens belong to fallback credit, the Claude Platform beta (`fallback-credit-2026-07-01`) for retrying a refused request on another model without paying for the conversation's cache twice.